**Q: My teammate wants `web_fetch` and `web_search` switched on in our Claude Managed Agents setup "just in case it comes in handy." Any reason to push back?**

Yes. "Just in case" doesn't meet the bar. Set `enabled` to true on either web tool only when the job, as it has been described, needs the web. An agent meant for general-purpose or open-ended work keeps both off, and the people using it should be told how to switch them on. In Python, the off state is written in the `configs` list of the built-in `agent_toolset_20260401` toolset:

```python
"configs": [
    {"name": "web_fetch", "enabled": False},
    {"name": "web_search", "enabled": False},
]
```

If a job does call for web access, change `enabled` to `True` on the tool it requires.